The MIT License covers contributions to the Zoom Developer Platform Agent Skills, and contributors agree to this by contributing. The term appears under the License heading at the end of the contributing guide for the Zoom plugin, a partner-built Claude plugin for planning, building and debugging Zoom integrations that lives in anthropics/knowledge-work-plugins at `partner-built/zoom-plugin/`.